Getting from an empty Go project to a usable Claude API client involves one path written twice: once in the terminal to install the SDK, and once in the code to import it. That path is `github.com/anthropics/anthropic-sdk-go/v2`. Installation is done with `go get github.com/anthropics/anthropic-sdk-go/v2`, and the Go file then imports the package. The last step is the function that builds the client, `anthropic.NewClient`.

```go
import (
    "github.com/anthropics/anthropic-sdk-go/v2"
)
```

```go
client := anthropic.NewClient()
```